Twenty cents per million tokens is what Claude Sonnet 5 charges for input that is read from the prompt cache, one tenth of its normal $2 input rate; other Claude models can have different read prices. Writing to the cache costs more than ordinary input on this model, and the amount depends on duration. The 1-hour cache write is $4 / MTok (million tokens), while the 5-minute cache write is $2.50 / MTok.